**Finding which chats an uploaded file was attached to**

*Q: Lots of my `claude_file_uploaded` events have `claude_chat_id` set to null. Does that mean those files were never used in a conversation?*

No. In the Claude Compliance API activity feed (`GET /v1/compliance/activities`), `claude_chat_id` is filled in only if the chat was known at upload time. It is null for the upload-then-attach flow, where the file is uploaded first and attached to a chat afterward, so a null value doesn't rule out later use.

To see which chats a file was later attached to, take the `claude_file_id` from the upload activity and call this Compliance API endpoint:

```
GET /v1/compliance/apps/chats/files/{claude_file_id}
```